**Quickest fix: swap the contractor's key for ours?**

*Code in our `limited` Managed Agents sandbox uses an API key from a contractor's organization. Changing `ANTHROPIC_API_KEY` to our own is one line, and I'd like this closed before December 14, 2026.*

Don't make that swap. In Claude Managed Agents (beta), the agent's tool settings, approvals, and budget don't apply to calls that sandbox code makes with an API key or access token from the session's organization, the one that runs the session.

Move the call instead. If the agent needs the result during the session, use a narrow custom tool that your application runs and whose input it checks. Otherwise, your own machine, CI, or servers can usually make it. Keys from your organization already in the sandbox should go too, with their remaining calls moved out.